**We moved from Zod to plain JSON schemas for Claude structured outputs in TypeScript. One field has a `minimum`. The SDK still flags responses that break it, yes?**

No, that check went away with the switch. The Claude TypeScript SDK's two helpers for structured outputs (responses that follow a JSON schema you send) differ on this point. `zodOutputFormat()` validates the response. `jsonSchemaOutputFormat()`, which passes a plain JSON schema to `client.messages.parse()`, performs no response validation.

The gap matters for constraints that the Claude API doesn't support, and `minimum` is one of them. A value below your minimum isn't caught by `jsonSchemaOutputFormat()`. If your application depends on such a constraint, either test `response.parsed_output` in your own code or use `zodOutputFormat()` for that request.